**Total beginner question. Our site lives at `www.example.com` and our docs at `help.example.com`. For Sign in with Claude, are those two domains I have to verify one by one?**

One proof handles both. Sign in with Claude, which is in beta, defines a domain as a hostname with any leading `www.` dropped, and your OAuth app's domain is whatever domain its homepage has. A homepage at `https://www.example.com` therefore gives the app the domain `example.com`.

You prove control of `example.com` by adding the DNS TXT record that the Claude Console gives you. That proof covers the domain itself plus its subdomains, so `help.example.com` is included, and the domain stays proven afterward. Allow time for the first proof, because a DNS change can take up to 48 hours to take effect.